**A 30-second limit for the interactive call only**

Picture a Java backend where a user waits on screen for one Claude API reply while other calls run in the background under the 10-minute default for non-streaming requests. Only the interactive call should give up after 30 seconds. The Anthropic Java SDK handles this with a second argument to `create`, a `RequestOptions` object from the `com.anthropic.core` package:

```java
MessageCreateParams params = MessageCreateParams.builder()
    .maxTokens(1024L)
    .addUserMessage("Suggest a title for this post")
    .model(Model.CLAUDE_OPUS_5_6)
    .build();

Message message = client.messages().create(
    params,
    RequestOptions.builder().timeout(Duration.ofSeconds(30)).build());
```